**A feature that shows up in no list**

When a needed Claude capability appears nowhere among the supported or unsupported features for a Google Cloud project, the person to ask is the Anthropic account representative. Before asking, look through the four supported groups: administration and compliance, Claude Code, Claude Managed Agents, and the Messages API features, which span skills, files, context management, tools and model capabilities. The Models API is confirmed as available. This layout applies to Claude Models on Google Cloud (Anthropic managed), the Anthropic-run Claude API with access and billing handled by Google Cloud.